**Why a hook's subagent can't run your command**

A developer asks a Claude Code hook's subagent to run `npm test`, and the command is denied. The fix is to add an allow rule, for example `Bash(npm test *)`, which lets the hook run the tests. The denial happens because any command needing approval is refused for this kind of handler: agent hooks (`type: "agent"`, experimental) execute in `dontAsk` mode.